Choosing the model for a Terraform-managed Claude Managed Agents agent means writing an object with an `id` field. The system prompt is a plain string, the built-in toolset goes in a list, and a description may be added. All of these are arguments of `anthropic_beta_agent` in the beta Anthropic Terraform provider, which needs an organization that has Managed Agents access:

```hcl
resource "anthropic_beta_agent" "assistant" {
  name        = "quickstart-assistant"
  description = "General-purpose assistant with the built-in toolset."

  model = {
    id = "claude-opus-5-6"
  }

  system = "You are a concise, careful assistant."

  tools = [
    {
      agent_toolset_20260401 = {
        configs = [
          { web_search = { enabled = false } },
          { web_fetch = { enabled = false } },
        ]
      }
    },
  ]
}
```